A student wiring up her first desktop agent has written code to grab the screen and convert click positions between resolutions. She wants to try each piece by hand to see whether it produces what she expects.

Anthropic's computer use reference implementation includes a tool debug panel for that check. It starts with:

```
uvicorn debug.server:app --reload
```

The panel is a small web UI that exercises each tool individually: take a screenshot, capture click coordinates, type, scroll, zoom. Anthropic's May 13, 2026 guide to computer and browser use with Claude describes it as useful for confirming that the capture pipeline and coordinate scaling are actually producing what the developer expects. The panel is one of three optional debugging aids in the reference implementation, and an integration works without it.